Claude Opus 4.8, Opus 4.7, Opus 4.6 and Sonnet 4.6 have thinking off when a Claude Messages API request leaves out the `thinking` field. All four accept `thinking.type` `"adaptive"`, where Claude determines whether and how much to think, and `"disabled"`. They differ on `"enabled"`: Opus 4.8 and Opus 4.7 return a 400 error, while Opus 4.6 and Sonnet 4.6 still accept it as deprecated extended thinking.